**Is `supportedCommands()` frozen at initialization?**

*I remember it returning the same list for the whole session, so I've never bothered calling it twice.*

That describes TypeScript Agent SDK versions before v0.3.216. In those releases, `supportedCommands()` returns the snapshot captured at initialization and never reflects mid-session changes. From Agent SDK v0.3.216 onward, the method tracks the latest push. Once an `SDKCommandsChangedMessage` arrives (the `subtype: "commands_changed"` system message emitted when the available commands change), calling `supportedCommands()` returns the same updated list that the message carried in its `commands` array. If you're pinned to an earlier SDK version, take the current list from that message's payload.